A text block in a `search_result`'s `content` array is cited whole or not at all in the Claude Messages API. `claude-opus-5-6` and the other supported models never cite a substring within a block, so the block size you send sets the smallest citation you can receive. When citations come back too long, divide `content` into smaller blocks that each stay on one point. More boundaries in the array give the citation more places to start and end, and `cited_text` then contains only the blocks that were cited.